**Q: Surprise of the day: a single Claude API response came back with three tool calls, and my handler only expects one. Bug?**

That is parallel tool use, and it's on by default in the Messages API. One response can request several tools, in which case it contains several `tool_use` blocks. To turn the behavior off, set `disable_parallel_tool_use: true`. The flag goes inside `tool_choice`:

```json
{
  "tool_choice": { "type": "auto", "disable_parallel_tool_use": true }
}
```

With the `auto` type, each response then has at most one tool call. It can also have none, because `auto` leaves the decision to call a tool with the model. If you'd rather keep parallel calls, update the handler to send back a `tool_result` for each `tool_use` block.